Upgrading a Claude SDK can change the shape of Agent Skills responses even when application code is untouched. Seven SDKs have a release where the beta namespace stops sending the `skills-2025-10-02` header: C# 12.44.0, Go 1.68.0, Java 2.59.0, PHP 0.45.0, Python 1.2.0, Ruby 1.67.0, and TypeScript 0.122.0. A Ruby application that reaches 1.67.0, for example, starts receiving fields such as `display_name` and `latest_version_id`, just as it would from `client.skills`. The namespace affected is `client.beta.skills`.